Rahul looks after a monorepo in which several services sign in to Google Cloud. He is trying to bring every package onto the same major version of Google's authentication library, and his dependency tree shows that the Claude client for Vertex pulls that library in as well. He wants to know which release lines up with version 10.

The Anthropic TypeScript Vertex SDK bumped its `google-auth-library` dependency to `^10.2.0` in version 0.19.0, released on 2026-06-30. That bump was the feature listed for the release. Rahul's services use 0.18.0 from 2026-06-18, the release before it. He moves them to 0.19.0, reinstalls, and inspects the tree again to confirm that the SDK now asks for `google-auth-library` at `^10.2.0`.